During a live trivia night, hundreds of phones hit a Rust server that asks Claude for hints. When the Claude API says requests are coming too fast, the server should show "try again shortly" and keep running, while other failures should propagate. At the moment it searches the error's text for the word "rate".

The Anthropic Rust SDK, which is in beta, gives failures a type. Any failed call returns a `CallError`, and errors sent back by the API appear as the `CallError::Api` variant. A match guard on `kind()` picks out the rate limit:

```rust
match client.messages().create(params).await {
    Ok(message) => println!("{}", message.text()),
    Err(CallError::Api(error)) if error.kind() == ApiErrorKind::RateLimit => {
        eprintln!("Rate limited: {error}");
    }
    Err(error) => return Err(error.into()),
}
```

By default the SDK also retries 429 responses up to two times on its own.